Four folders appear in the storage bucket that a fitness-coaching app set up for Anthropic's investigation requests, and the developer drawing the team's workflow diagram can't tell which one the team writes to.

This is the Case bucket of Enterprise Frontier Safeguards (beta) on Claude Platform. A Safety Case is a request to investigate a set of messages, and on Amazon S3 its files are sorted by prefix:

* `review-cases/` holds one Safety Case file per case. Triage and reviewers read it.
* `review-notices/` holds the Safety Notices that Anthropic writes as files, one each. Triage and reviewers read it.
* `transcripts/flagged/` holds a Transcript of each message in a Safety Case. Reviewers read it.
* `review-responses/` holds your response file for each case. Reviewers write here.

With a Google Cloud Storage bucket set up from the Claude Console's Terraform file, each path starts with a folder named after your Anthropic organization ID.